A specialist should be able to read one part of a trial forecast report in ten minutes and trust every number in it. Anthropic's Clinical Trial Forecast skill pursues that goal by giving Claude the role of copy editor for that part. The role is defined in a template whose slots (`{{report_kind}}`, `{{indication}}`, `{{asset}}`, `{{audience}}`, `{{title}}`, `{{section}}` and `{{style_guide}}`) are filled in before use, and where the style guide and the prompt disagree, the style guide wins. The template lives in the anthropics/life-sciences GitHub repository at `clinical-trial-forecast/prompts/copyedit_section.md`.